Code mode, also called Claude Code, is one of three modes in the Claude desktop app, next to Chat and Cowork. It is a full development environment that runs inside the user's codebase and has terminal and git access. Claude Code is built for developers who are writing and shipping software.